Deciding whom to contact first for user interviews comes down to how close each person is to the problem. Before that ranking, a founder defines the job titles, company types, team structures, and seniority levels most likely to feel the problem acutely, then finds the communities, events, LinkedIn groups, and Slack workspaces where such people gather. A precise profile beats a long contact list because learning depends on asking good questions of the right people, says the customer discovery advice in Anthropic's "The Founder's Playbook: Building an AI-Native Startup."